Dropping is the usual fate of a thinking block in a Claude batch item when the content before it has changed and the item says nothing about what to do. No 400 "bound to a different conversation" error is raised; the API removes the block that failed the prefix check. Don't count on removal everywhere, though, because some models can let the block through instead. Both outcomes describe a Message Batches item whose `params.thinking.block_binding.prefix_mismatch_behavior`, a setting from the `thinking-binding-controls-2026-08-01` beta, is unset.